**Q: License needed to get a plugin listed in the Claude plugin directory? If so, where does it go?**

Yes. The Claude plugin directory won't list a plugin that has no license. You have two ways to supply one, and either is enough:

- Add a file named `LICENSE` to the plugin folder, which is the folder holding `.claude-plugin/plugin.json`.
- Set `license` in `plugin.json`, the plugin's manifest.

With neither in place, selecting **Validate** in the developer portal on claude.ai reports **License missing**, a finding that blocks submission until you fix it. If your plugin lives in a subfolder of the repository, that subfolder is where the `LICENSE` file belongs. Claude Code's `claude plugin validate` command doesn't test for a license, so a local pass says nothing about this rule.